Get Activity Summaries (`GET /v1/organizations/analytics/summaries`, Claude Enterprise plan, `read:analytics` scope) answers a successful request with status 200 and a JSON object holding `data` and `next_page`. The `data` array has one summary object per day. Each object contains `starting_at`, `ending_at`, seat and invite counts, daily, weekly and monthly active-user counts and adoption rates, and per-product counts for Cowork, Chat and Cowork unified, chat, Claude Code, Claude Design, Claude Tag, Claude in Office and Claude Science. Every per-product count except Cowork's is optional and may be omitted.